**My Zoom Video SDK web app joins the session, but I don't see any video. Where do I start?**

The video-sdk/web skill, part of the partner-built Zoom plugin for Claude in the anthropics/knowledge-work-plugins repository, gives two checks for video that isn't showing in a Zoom Video SDK for Web app: use `attachVideo()`, and check the events. `attachVideo()` returns a VideoPlayer element that you append to the DOM. The SDK is event-driven, so your code must listen for events to render participant videos, and the skill names `peer-video-state-change`, `user-added` and `user-removed` as the key ones. If you joined mid-session, existing participants' videos won't render automatically; iterate `getAllUser()` and call `attachVideo()` yourself. The skill's `examples/video-rendering.md` covers this topic.